**Q: What scope does Zoom's dashboard call for meeting quality scores need?**

The endpoint is Get meeting quality scores, one of the Zoom Account Dashboards endpoints, and its scope comes in two variants. The granular OAuth scopes reference in the partner-built Zoom plugin (Anthropic's knowledge-work-plugins repository), which maps Zoom API endpoints to scopes, lists these:

```
dashboard:read:meeting_quality_score:admin
dashboard:read:meeting_quality_score:master
```

Watch the spelling when you copy it, because the endpoint name says "scores" in the plural while the scope uses the singular `meeting_quality_score`. It is also a separate scope from the one listed for Get meeting details, which is `dashboard:read:meeting` with the same two suffixes.